`url` and `authorization_token` are both required on a `github_repository` resource, which is an entry in the `resources` array of CreateSession in Claude Managed Agents (beta). Two more fields are optional. `checkout` picks what to check out, and omitting it gives the repository's default branch. `mount_path` sets the location, which otherwise defaults to `/workspace/<repo-name>`.

```json
{
  "type": "github_repository",
  "url": "https://github.com/owner/repo",
  "authorization_token": "ghp_...",
  "checkout": { "type": "branch", "name": "main" }
}
```